**Pre-deployment checklist for an agent that uses both toolsets**

This Python agent passes a browser toolset and a computer toolset, both in beta, to the SDK's tool runner, which runs the agentic loop. `client` is the SDK client. `browser` and `desktop` are instances of your own browser and computer toolset classes.

```python
runner = client.beta.messages.tool_runner(
    model="claude-opus-5-6",
    max_tokens=1024,
    tools=[browser, desktop],
    messages=[
        {
            "role": "user",
            "content": "Copy the heading on example.com into the open text editor.",
        }
    ],
    stream=True,
    run_tools_eagerly=True,
)
for stream in runner:
    print(stream.get_final_message())
```

1. **Match the model to the platform.** The code names Claude Opus 5.6. That model supports the toolsets on the Claude API, Claude Platform on AWS, Claude Models on Google Cloud (Anthropic managed and Google managed) and Microsoft Foundry (hosted on Anthropic). Amazon Bedrock and Microsoft Foundry (hosted on Azure) don't list it.
2. **On Foundry, record the hosting.** Anthropic hosting brings the Claude API's 14 models. Azure hosting narrows the choice to Claude Haiku 5.5, Claude Sonnet 5, 5.5 and 5.6, and Claude Opus 4.8, 5 and 5.5, seven in total.
3. **Check any Haiku alternative.** If a second configuration uses Haiku, it must be Claude Haiku 5.5. That is the only supported Haiku model, and every platform with the toolsets lists it.
4. **Review the desktop side.** The computer use tool comprises 17 tools, relies on coordinates and has image limits. The SDK doesn't resize a computer toolset's images, and the API rejects an image over the model's limits.
5. **Review the browser side.** The browser use tool has member tools and a `browser_state` block.
6. **Cover security twice.** The two tools have separate security considerations, and this agent is subject to both.